To tell a cloud review in Claude Code what you care about, type a phrase of several words that doesn't name a branch or pull request. Claude Code attaches the phrase to the review as a note, reviews your current branch, and Claude relates the findings to what you wrote. The line `/code-review ultra check my auth changes` works this way. A lone word is read differently, as a base branch or PR number. Both readings belong to the `ultra` argument of `/code-review`; without it, the remaining text is simply the review target.